Logs that show no attempt when Claude's request failed can mean the identity token was never issued, which is a case to raise with Anthropic. That conclusion holds only after a few checks: the logs have had time to arrive, the reason doesn't mention a refused sign-in, and neither reused AWS credentials nor an unlogged Google refusal accounts for the silence. This reasoning applies to federated agent access in Claude Tag when Claude reports HTTP 502 `injection failed`.